**Self-check: five cases involving a model newer than the server's release**

Each case concerns a self-hosted Claude Managed Agents server, where `inference.provider` selects the destination of model calls. A model entry is an entry for one model in the server's settings.

**1. The provider is `bedrock`. Saving an agent fails with `model is not supported`, and you suspect that the server can't read Amazon Bedrock's model list. What do you inspect?**
Inspect the list permissions and `inference.list_models`.

**2. The provider is `bedrock` and the list is readable. None of the model's inference profiles has an ID that begins with your `model_id_prefix`. What happens, and what resolves it?**
Amazon Bedrock lists the model under another ID, so the save can fail with `model is not supported`. Mapping the model ID resolves it.

**3. The provider is `anthropic`, and `ANTHROPIC_BASE_URL` names a gateway. Why might the same error appear?**
The server relies on the provider's model list to find a newer model, and that gateway might not serve the list.

**4. A colleague expects `system.message` events to work on the newer model because the provider is `anthropic`. Is that correct?**
No. These events are off by default for a newer model under every provider: `anthropic`, `bedrock`, `vertex`, `foundry` and `gateway`. The model entry setting `system_message_supported` is the one to check before turning them on.

**5. A model entry for the newer model omits `effort_default`. What is the risk?**
The model can pick up the default effort level that belongs to an earlier model. Any model entry that you add should set `effort_default`.

In every case where the answer changes a setting, restart the servers afterward.